A QA engineer wrote a small local tool that opens one browser when it starts and keeps it in memory while an assistant clicks through test pages. He hears that sessions are going away and wonders whether his tool will stop working.

His tool is a stdio Model Context Protocol (MCP) server. SEP-2567 (created 2026-03-11, Final status), the proposal that removes MCP sessions, does not mechanically break it in its default deployment. The process still lives, so a single in-memory browser keeps working with a stdio client that spawns one process. Stdio servers never had the `Mcp-Session-Id` header, so its removal does not touch them.

The SEP still says such servers SHOULD NOT rely on process-lifetime state and SHOULD migrate to explicit state handles. A handle is a server-minted identifier that a `create_*` tool returns and the model passes into later tool calls.